**Writing a plugin's installation setting with the beta methods in PHP**

Code that writes a plugin's installation setting through the beta plugins methods of the Anthropic PHP SDK met a rename on 2026-12-14. Version 1.21.0 aligned the beta method's name with the non-beta one, so the old `set` became `update`. This came with the release's support for plugins and plugin marketplaces outside beta. The API also stopped requiring one header, which the beta methods dropped: `ce-plugins-2026-09-01`.